**Someone sent me an agreement to sign and I'm new to Claude plugins. What are the steps for using the LegalZoom one?**

Start by pasting the contract or attaching it; the plugin's review command accepts PDF, DOCX or pasted text. Then type:

```
/review-contract
```

The LegalZoom plugin returns an AI-driven risk assessment, which its listing says is not legal advice. Read through the analysis, and if it flags any issues, use the plugin's attorney-assist skill to schedule a consultation with a licensed attorney about them. That second step requires a LegalZoom Business Attorney Plan.